A restaurant group's recruiter, Jamal, spends his afternoons reading applications and leaving notes for the general managers who make the hires. He also wants to put in for a week off next month. He is curious which tools Claude would have for these tasks if he connected BambooHR.

On the BambooHR listing in the Claude marketplace, the hiring tools include `get-applications`, `get-application-details`, `create-application-comment` and `get-job-summaries`. The time off tools include `create-time-off-request`. The listing describes Claude as able to review applicants and where they sit in the pipeline, and to submit time off requests. After connecting, Jamal can ask Claude about his candidates and ask it to submit his week off, with each request running as his BambooHR user.